Right after you archive a credential in Claude Managed Agents (beta), a plain listing of the vault's credentials shows one entry fewer. The default for list calls is to leave archived records out, and vault listings behave the same way. To see archived vaults or credentials next to the active ones, add `include_archived=true` to the list request. Results remain paginated and sorted newest first.